**From a type in your code to Claude's JSON and back**

Say an application extracts order details and already has an order type defined in its code. To make Claude answer in a fixed JSON shape, the developer supplies a JSON schema and Claude's response follows it, which Claude Platform calls structured outputs. Writing the schema by hand can be skipped. For the Messages API, the SDKs can derive the schema from the order type and turn the reply into that type, using the typed structured output helpers.